A remote MCP server that a Claude Enterprise organization has added appears in the Claude API as an object marked `"type": "connector"`. Its name is `BetaConnector`, and it is what a successful request to Get Connector (`GET /v1/organizations/connectors/{connector_id}`) sends back. Get Connector is a beta endpoint of the Connectors API, usable only by Claude Enterprise organizations, with HIPAA-readiness-enabled organizations and Claude Platform (Claude Console) organizations left out.